**Q: On Claude's computer use toolset, can I defer loading for a few actions and leave the rest as they are?**

No. On `computer_toolset_20260801`, `defer_loading` must have the same value on every enabled member, so a mix isn't the way to configure it. Members are the individual tools in the toolset, such as `screenshot`, `type` and `zoom`.

Placement changes as well. If your `computer_20251124` or `computer_20250124` entry set `defer_loading` directly, move it off the entry and into the `configs` object, where it is set for each enabled member. While you are editing the entry, remove any other options that client toolset entries don't support.